**Q: In the fraud-detection skill's state Medicaid policy crawl, my understanding is that it simply takes the first unchecked state on a list. Is that right?**

Yes. The instructions in `state-policy/CRAWL.md`, part of the fraud-detection skill in Anthropic's healthcare plugin (anthropics/healthcare), begin every tick of the loop by reading the checklist file `STATES.md` and finding the first row marked `[ ]`. That row's state is the one to process. Later in the same tick the row is flipped to `[x]`, so the next tick lands on a different state. The checklist also supplies the stopping rule: if `STATES.md` has no `[ ]` row left, the crawl is done and the loop stops.